Someone looking in the Claude marketplace for a way to register and manage domains through conversation will find a listing from GMO Pepabo. The company, GMO Pepabo, Inc. (GMOペパボ株式会社 in Japanese), operates a domain registration service, and its plugin connects to that service. Both share a name: the service is Muumuu Domain (ムームードメイン), and the plugin is listed as MuuMuu Domain.